**Could somebody post a minimal save-and-reload snippet for `MessageNewParams`, with a check that nothing changed?**

Here is the pattern for the Anthropic Go SDK, where `original` is the `anthropic.MessageNewParams` value that you want to keep. `param.SetJSON` needs SDK v1.20.0 or later.

```go
b, err := json.Marshal(original)
if err != nil {
	panic(err)
}

var params anthropic.MessageNewParams
if err := params.UnmarshalJSON(b); err != nil {
	panic(err)
}
param.SetJSON(b, &params)

b2, _ := json.Marshal(params)
fmt.Println(string(b) == string(b2)) // true
```

`UnmarshalJSON` makes the fields readable, and `param.SetJSON` attaches the stored bytes. From then on, `params` marshals to the stored JSON and not to its fields, which is why the comparison prints `true`. It also means that editing a body field on `params` won't change what goes to the Claude API.